Who connects a Foundry resource to the organization where your end customers' user profiles are created? On Claude in Microsoft Foundry deployments hosted on Anthropic, the link is requested through people: you write to your Anthropic account team and wait until they confirm it. What gets linked is the organization that holds the Foundry resource. Your message needs the ID of the profile-creating organization, which is on the Claude API, together with the Azure tenant ID of the Foundry resource.